**`ToolAnnotations` on a web search tool**

`ToolAnnotations(readOnlyHint=True, openWorldHint=True)` marks a Python Agent SDK tool as read-only and as interacting with external entities, a fit for web search. Import `tool` and `ToolAnnotations` from `claude_agent_sdk`, then pass the object as the `annotations` argument of the decorator, after the name, description and input schema. Clients shouldn't use such hints for security decisions.

```python
from claude_agent_sdk import tool, ToolAnnotations
from typing import Any


@tool(
    "search",
    "Search the web",
    {"query": str},
    annotations=ToolAnnotations(readOnlyHint=True, openWorldHint=True),
)
async def search(args: dict[str, Any]) -> dict[str, Any]:
    return {"content": [{"type": "text", "text": f"Results for: {args['query']}"}]}
```